A publisher who wants MCP (Model Context Protocol) host applications to pick how a server is installed can offer two routes in the same listing. One host might connect to the remote endpoint `https://email.example.com/mcp`, and another might install the npm package `@example/email-integration-mcp`. In the MCP Registry, which is currently in preview, the publisher provides that choice by writing a `server.json` that contains the `remotes` property together with the `packages` property.